Makebox Ghl is the connector included in Task Manager for GoHighLevel, a plugin in the Claude marketplace for running GoHighLevel tasks from the chat. The address it connects to is `mcp.makebox.ai`. In the plugin's "What's included" list, Makebox Ghl appears first, ahead of the skills such as add-tasks, find-tasks and plan-my-day.